**The connect button is grayed out**

Tomás, an admin at a publishing house, has typed an address into Claude Tag's **Connect a gateway** dialog, but **Run check and connect** won't respond to clicks.

The button stays disabled until he selects the checkbox labeled **This gateway checks that each token's subject belongs to your organization**. A gateway is the service his company runs between Claude and its internal systems, and the subject is the token's `sub` claim, naming one agent in one organization. Every organization's tokens come from the same issuer, which is why this subject check is required.

Tomás should tick the box only if the gateway really rejects every subject outside his organization. Three methods qualify: an explicit list of subjects, a match on the subject prefix, or a check of the `tenant` claim. He confirms with the developer which one is deployed before selecting it.